A security engineer at a logistics firm spends every Monday the same way. Someone publishes a new trick for misleading AI agents, she writes a fix for it, and by the following week there is another one. She wants to know whether there is a way off this treadmill.

Anthropic's guide "Zero Trust for AI Agents" describes her position directly: "Identifying and mitigating current threats keeps you reactive, always chasing the next exploit." The guide argues that an organization stands on firmer ground when it builds its agentic solutions on Zero Trust principles.

The guide lays those principles out in three capability tiers, called Foundation, Enterprise and Advanced. It tells security architects and engineers to work through the tier tables and workflow sections, and it treats agent identity and authentication as the foundation for every other security capability.